**Test plan: version header handling in a shared Claude Compliance API client**

*Scope.* A shell wrapper sends cURL requests to endpoints under `/v1/compliance/*`. These tests confirm that it handles `anthropic-version`, the header that selects the API version and that every Compliance API request must include.

*Baseline request.*

```bash
curl --fail-with-body -sS \
  "https://api.anthropic.com/v1/compliance/activities?limit=1" \
  -H "x-api-key: $ANTHROPIC_COMPLIANCE_ACCESS_KEY" \
  -H "anthropic-version: 2026-10-21"
```

The key must carry `read:compliance_activities` for this Activity Feed call.

| Case | Header state | Expected platform behavior |
| --- | --- | --- |
| 1 | An available version, such as `2026-10-21` | The version is accepted. |
| 2 | Present with an empty value | 400 `invalid_request_error` from every endpoint. |
| 3 | A value that is not an available version | 400 `invalid_request_error` from every endpoint. |
| 4 | Header absent | Depends on the endpoint: some return 400 `invalid_request_error`, and the others process the request as version `2023-06-01`. |

*Notes for the tester.* Cases 2 and 3 are uniform, so one endpoint demonstrates them. Case 4 is the one that hides defects. A request without the header may succeed against one endpoint under `2023-06-01` and be rejected by the next, so a passing call does not prove that the wrapper set anything.

*Pass criterion.* Inspect the outgoing request itself and assert that `anthropic-version` is present, non-empty, and an available version. Setting it in one shared place lets identical code work across all endpoints.